# Worked example: setting up a three-service team on Claude Platform

A team in late June 2025 runs a Java backend, a Go worker and a Ruby web app. It also has a chat prototype built on an OpenAI integration. The lead has three questions to settle.

**Is each language's Anthropic SDK stable?** The answer is yes for all three. Java came first, moving from beta to its first stable release on March 31, 2025. That same day the Go SDK went from alpha to beta, and its first stable release followed on May 22, 2025. The Ruby SDK launched in beta on April 9, 2025 and became stable on May 21, 2025, one day before Go.

**Can the prototype test Claude before anyone ports it?** It can, through the OpenAI-compatible API endpoint that launched on February 27, 2025. The engineer edits only the API key, base URL and model name. Core chat completions functionality is what the compatibility layer supports, and that matches what this chat prototype uses.

**Can engineers watch traffic and spending themselves?** The engineers hold the Developer role in the Claude Console. Before June 23, 2025, that role opened the Usage page but not the Cost page. From that date on it opens both.

Suppose the Go worker hits a burst of 429 responses, the status for rate limit errors, during a load test. An engineer opens the Usage page, which since May 22, 2025 has included 429 error rates along with minute- and hour-level granularity. The minute-level view suits a short test. The same engineer can then open the Cost page to review spending without needing a different role.